**Reference: the `## Business context` owner profile**

The smb-onboard skill in Anthropic's Small Business plugin tells Claude to save what it learns about a business as an owner profile in the Cowork session memory directory. The block sits under the heading `## Business context`. Every other skill locates it by heading match, so the heading must not be renamed and the field names must not change. Where a memory file already exists, Claude is to append or update this section alone and leave the other content untouched.

The template is:

```markdown
## Business context

- **Business:** <one-liner — industry, product/service>
- **Size:** <number of people, including owner>
- **Top headaches:** <headache 1> · <headache 2> · <headache 3>
- **Connected tools:** <comma-separated list of active connectors, by product name — "Trello", never a registration name like "small-business:trello">
- **Country:** <ISO 3166 two-letter code, e.g. GB, AU, NZ, US, CA>
- **Currency:** <ISO 4217 code the business invoices in, e.g. GBP, AUD, USD>
- **Financial year end:** <day and month, e.g. 30 June, 31 March, 31 December>
- **Weekly cadence:** <trigger phrase and day, e.g. "weekly check-in every Monday">
- **Website:** <URL, if any>
- **Brand colors:** <primary and secondary colors, from the website or the owner's plain-words description, if any>
- **Logo:** <logo image URL pulled from the website, if any>
- **Output preference:** <"visual artifacts" (default), "docx", "md", "notion", "canva", or "best for skill">
- **Notion destination:** <the parent page or database the owner named for skill output, if the preference is "notion"; asked once, the first time a skill needs it>
- **Canva brand kit:** <the name and id of the Canva brand kit the owner chose for skill output, or "none", if the preference is "canva"; asked once, by brand-style Step 4 or the first time a skill needs it>
- **Onboarded:** <YYYY-MM-DD>
```

Several fields have fixed formats. Country follows ISO 3166 with two letters, Currency follows ISO 4217 and reflects the invoicing currency, and Financial year end is a day and a month. Connected tools go by product name rather than registration name.

Two fields depend on Output preference, which has six possible values and defaults to "visual artifacts". Notion destination applies only to "notion", and Canva brand kit applies only to "canva". Each is asked once: the Notion destination the first time a skill needs it, and the brand kit either at Step 4 of the brand-style skill or the first time a skill needs it.